**Q: I've used ensemble screens before. Is the "all three" column in Binder Gauntlet's back-test simply an average over the predictors?**

Yes. In Anthropic's Binder Gauntlet skill, "all three" is the mean of the three programs in the screen: fast single-sequence ESMFold2, full ESMFold2 with the target's alignment, and Protenix with the target's alignment. Each program runs five seeds and the best seed is kept. The quantity being averaged is ipSAE (Dunbrack, 2025), an interface confidence score, taken as the lower of the two chain directions. In the PD-L1 back-test the binder side was always folded from its sequence alone, and no similarity filter was applied.